After uploading a new build of the sales team's proposal plugin, Marcus got a successful response, yet account managers kept seeing the old behavior. He assumed that success meant the new build was live.

In the Claude Enterprise Plugins API, `POST /v1/organizations/plugins/{plugin_id}/versions` (Create Plugin Version) makes the uploaded version the one served to members, with one exception: when the Plugin's served version has been pinned, the upload does not replace it. The response can't settle which case applies, because it describes only the version that was stored.

To find out what members are actually getting, Marcus has to read the Plugin itself back after the upload and check which version it serves. A pinned served version would explain why his colleagues saw no change.